Every Monday, a car-wash chain's Python script has an agent summarize supply usage. The loop handles replies and the idle signal, but when something goes wrong the manager gets no explanation. Claude Managed Agents (beta) reports problems in a session through the `session.error` event, which arrives on the same stream as the other events, so the loop needs a branch for it:

```python
for event in stream:
    match event.type:
        case "session.status_idle":
            break
        case "session.error":
            error_message = event.error.message if event.error else "unknown"
            print(f"\n[Error: {error_message}]")
            break
```

The `stream` object is the one opened with `client.beta.sessions.events.stream(session.id)`. The conditional reads `event.error.message` when `event.error` is present and falls back to `"unknown"` otherwise. After printing the message, `break` leaves the loop.